`option.FederationOptions` holds the four identifiers that the Anthropic Go SDK (`github.com/anthropics/anthropic-sdk-go/v2`) uses for Workload Identity Federation: the federation rule, organization, service account and workspace IDs. It is passed to `option.WithFederationTokenProvider` after the token provider, here `fetchJWTSVID`, a `func(ctx context.Context) (string, error)` that returns a SPIFFE JWT-SVID (a signed workload identity token). The resulting client sends requests with `client.Messages.New` in the normal way, for example with `anthropic.ModelClaudeOpus5_6`.

```go
client := anthropic.NewClient(
	option.WithFederationTokenProvider(fetchJWTSVID, option.FederationOptions{
		FederationRuleID: os.Getenv("ANTHROPIC_FEDERATION_RULE_ID"),
		OrganizationID:   os.Getenv("ANTHROPIC_ORGANIZATION_ID"),
		ServiceAccountID: os.Getenv("ANTHROPIC_SERVICE_ACCOUNT_ID"),
		WorkspaceID:      os.Getenv("ANTHROPIC_WORKSPACE_ID"),
	}),
)
```